The array-of-pairs pattern lets Claude structured outputs carry data with arbitrary keys. Each array item is an object with two required string properties, `key` and `value`, and sets `additionalProperties` to `false`, as all objects must. The unknown name travels as the content of `key`, so the schema never has to list it. Some rules differ on Claude 5.5 and earlier models.

```json
{
  "type": "array",
  "items": {
    "type": "object",
    "properties": {
      "key": { "type": "string" },
      "value": { "type": "string" }
    },
    "required": ["key", "value"],
    "additionalProperties": false
  }
}
```